Priya runs a candle shop that already sells through GoDaddy. This month she hired two part-time assistants, and each needs a work email address. Her online shop also needs routine upkeep. She has heard of a chat tool for people starting a business and wonders whether it offers anything to someone who is already set up.

It does. The GoDaddy plugin for Claude serves existing GoDaddy customers as well as newcomers. Its listing in the Claude marketplace says: "If you're already a customer, you can manage an existing storefront or set up new mailboxes." Those two uses match both of Priya's needs. She can look after the storefront she already has from chat, and she can set up new mailboxes for her assistants. The condition attached to both uses is being a GoDaddy customer already, which she is.